Tag values that are set, changed or removed in Claude Code are logged by the Compliance API (GET `/v1/compliance/activities`) under a type that depends on what was tagged. For a routine, also known as a scheduled task in the apps, the type is `ccr_routine_tags_updated`. For a session, meaning a single coding interaction with Claude, it is `ccr_session_tags_updated`. Other session events have their own types: a new session is `ccr_session_created`, changed settings are `ccr_session_updated`, and deletion is `ccr_session_deleted`.